**`set` and `setx` for Claude Code in Windows CMD**

Windows CMD has two commands for giving Claude Code an environment variable. `set` assigns it for the current terminal session and must run before `claude` starts:

```batch
set API_TIMEOUT_MS=1200000
claude
```

`setx` assigns it for every session, and you open a new terminal after running it:

```batch
setx API_TIMEOUT_MS "1200000"
```

The syntax differs: the `set` line joins name and value with an equals sign, while the `setx` line separates them with a space and quotes the value.